**The first thing a new commercial contracts user is asked**

"Quick or full?" is the choice a user must make before the rest of setup is shown. The short preamble that poses it first names the intended audience, people reviewing, negotiating and managing vendor agreements, SaaS MSAs (master services agreements), NDAs and renewals, and sends anyone whose area is different to `/legal-builder-hub:related-skills-surfacer`. This fork-first preamble belongs to the cold-start-interview skill of the `commercial-legal` plugin in Anthropic's claude-for-legal repository.